**Copying the refused request as a template for the retry**

Reusing the original request body is a quick way to build a retry on a different model, but three edits matter. Drop the `fallbacks` field if the copy has one. Choose the new model only from those permitted for a fallback credit retry. Keep other changes within what such a retry permits, which covers fields that can change and fields that can be removed but not added; `resumption` changes as well. These constraints apply on the Claude API when a Resumable Messages (beta) refusal reports `available_on_other_model`.